**Substituting your own entry for a plugin's MCP server**

An administrator of Claude Desktop on 3P (third-party) can have the app use an organization-defined entry rather than the remote MCP server that a plugin supplies. The new entry carries the plugin server's `url` and a `transport`, plus one of two fields, `oauth` or `headersHelper`. The app makes the swap when the entry shares its name or its `url` with the plugin server. Such an entry goes in the `managedMcpServers` key.